**Troubleshooting questions on the Common Room prospect skill**

These answers describe the instructions that the prospect skill in the partner-built Common Room plugin gives Claude for querying and presenting company lists.

**A domain lookup in Prospector returned unrelated companies. What went wrong?**
The skill attributes that result to the `like` operator. To find a company by domain, the query on `ProspectorCompany` should filter `groupWebsite` with `eq` and the domain, which is an exact match.

**Why might a request be met with a question before any query runs?**
Common Room has two company object types: `ProspectorCompany` for companies not yet in Common Room and `Organization` for those already in the workspace. The type has to be settled first. Where a request could mean either, Claude is told to ask whether the user wants net-new companies or wants to filter accounts already in the workspace.

**Can both types share one table?**
No. The skill says never to mix `ProspectorCompany` and `Organization` fields in one list.

**What if the list is too long or too short?**
At 50 or more results, the instruction is to summarize and suggest a filter to narrow by. Under 5 results, it is to name the criterion to relax. Any follow-up from the user modifies the current filter and does not start a new search.

**Why isn't the list alphabetical?**
Signal strength or fit score sets the order wherever one is available.

**What does a dash in a cell mean?**
A "—" marks a missing field. Claude is to show only what the query returned.

**Why are some rows flagged?**
The skill asks for a flag where data is thin or where the most recent signal is older than 90 days.